Migrating a Java project from Maven to Gradle does not change which Claude API library it depends on, only how the dependency is written. A Maven build lists a group, an artifact and a version in three tags, while Gradle packs them in that order into a single colon-separated argument. For the Anthropic Java SDK, the group is `com.anthropic`, the artifact is `anthropic-java`, and the version is `3.24.0`.

```xml
<!-- Maven -->
<dependency><groupId>com.anthropic</groupId><artifactId>anthropic-java</artifactId><version>3.24.0</version></dependency>
```

```groovy
// Gradle
implementation("com.anthropic:anthropic-java:3.24.0")
```